During a livestreamed coding session, the creator of a chess-commentary bot flashes a terminal that may have shown the bot's Claude secret. Viewers could have copied it, and she wants it stopped right away.

A Developer API key that might have leaked should be disabled or deleted on the API keys page of the Claude Console (`platform.claude.com/keys/api-keys`). The two actions differ in whether they can be reversed. **Delete** is permanent. **Disable** stops the key and leaves a way back, since **Re-enable** turns it on again.

That way back has a condition. Re-enabling isn't possible while **Allow creating new API keys** is turned off, a setting that an organization admin controls for the whole organization on the Console's Security page. If she reviews the recording and finds that nothing was visible, she can restore a disabled key only with that setting on.